The `tool.list` hook of sec-default, the organization security mod built into Claude Code, protects changes that the organization's own hooks make to the session's tool pool. A tool added by a hook in the organization's tiers (`prepend` or `append`) is listed as those tiers listed it. A tool removed by such a hook stays removed. Both hold whatever a person's plugin lists and whichever order the hooks ran in. One limit applies: a plugin the organization seats ahead of sec-default runs outside it, so sec-default holds no tool that plugin adds.